**Q: Every event I receive from this MCP server has `cursor: null`. Is the server broken? How do I catch up after a disconnect?**

The server is allowed to do this. Replay is optional per event type in the MCP Events extension (SEP-3415, created 2026-10-05). When a type doesn't support it, the server MAY return `cursor: null` in any delivery: a poll result, a push `notifications/events/event` or `notifications/events/active`, or a webhook payload. The typical reason is a push-only upstream system with no addressable history.

Catching up through replay is not possible for such a type. Your client MUST NOT try to persist or replay from a `null` cursor. On reconnect or resubscribe it sends `cursor: null`, which starts from now, and accepts that events during the gap cannot be recovered.